**Three routes to a customized Claude Code**

Owen is a freelance web designer with little JavaScript experience. He has seen colleagues' Claude Code sessions with extra panes and commands, and figures that customizing his own is out of reach.

Those extras are the sort of thing that mods add. A mod is a plugin that changes how Claude Code looks and behaves, and there are three ways to get one:

- **Use one that is built in.** Some of Claude Code's own features, such as `/diff`, are mods.
- **Make one.** Owen can describe what he wants in a Claude Code session, and Claude writes the mod. Writing one himself is the way to learn how the code works.
- **Install one.** Mods install as plugins from a marketplace.

For installing, he should stick to authors and marketplaces he trusts, since a mod runs with his permissions.